**One way to message both Anthropic-hosted and self-hosted sessions**

A developer may have some Claude Code cloud sessions hosted by Anthropic and others running on the company's own hosts through a self-hosted environment (a public beta for Team and Enterprise plans). Sending a follow-up from the terminal does not require a different tool for each. Where the session executes makes no difference to how the message is posted, because a single CLI command, used after `claude auth login`, serves both:

```bash
claude -p "your message" --cloud <session-id>
```